**`analytics.apps.chat.projects.list` and `analytics.projects.list` (Anthropic Python SDK, beta)**

`client.beta.organization.analytics.apps.chat.projects.list(**params)` and `client.beta.organization.analytics.projects.list(**params)` are two different beta methods in the Anthropic Python SDK, despite both ending in `projects.list`. The first sends GET /v1/organizations/analytics/apps/chat/projects and returns `SyncPageCursor[BetaAnalyticsProjectActivity]`. The second sends GET /v1/organizations/analytics/projects and returns `SyncPageCursor[BetaAnalyticsSessionProjectActivity]`.

```python
chat_projects = client.beta.organization.analytics.apps.chat.projects.list(**params)
projects = client.beta.organization.analytics.projects.list(**params)
```